"Event callbacks not handled consistently" is an entry in the Flutter troubleshooting guide of the Zoom plugin for Claude. It gives three instructions for apps built on the Zoom Video SDK. Register the event listener before critical actions, avoid scattering listeners across multiple widgets, and centralize callback dispatch into one state path.